An education company sells an essay feedback tool to school districts that prefer different clouds. The prototype calls the Claude API directly and depends on reusing a long grading rubric across requests. Before promising other deployments, the lead developer checks whether that reuse is available elsewhere or would require a workaround.

The feature in question is prompt caching, which lets a request resume from an already processed prompt prefix, and it has stable status across the platforms. On the AWS side, it is stable on Amazon Bedrock, on Amazon Bedrock (bedrock-runtime), and on Claude Platform on AWS. For Google, both Claude Models on Google Cloud offerings, Anthropic managed and Google managed, have it as stable. Microsoft Foundry does too, as does the Claude API itself. The rubric design can therefore rely on prompt caching on any of these seven.